`openssl req -x509` is the command that creates the certificate authority (CA) in the Claude Platform MCP tunnels quickstart (research preview). It writes the key to `data/ca.key` and the certificate to `data/ca.crt`, using RSA 2048 and a validity of 3650 days. Three extensions are added through `-addext`. The macOS and Linux form is:

```bash
openssl req -x509 -newkey rsa:2048 -nodes \
  -keyout data/ca.key -out data/ca.crt \
  -days 3650 -subj "/CN=mcp-tunnel-ca" \
  -addext "basicConstraints=critical,CA:TRUE" \
  -addext "keyUsage=critical,keyCertSign,cRLSign" \
  -addext "subjectKeyIdentifier=hash"
```